Claude Startups, Anthropic's program for early-stage founders building on Claude, has a full cohort and is not accepting new applications for now, according to its program page. Anthropic says there that interest in the program has been far higher than it expected. Founders who subscribe to the Claude Startup newsletter will hear when applications open for the next cohort. That newsletter also carries founder stories, playbooks, and product news.